On Monday a solar installer's sales rep sent follow-up texts to a dozen homeowners. By Wednesday he has booked nothing, and he can't tell whether people ignored him or the texts never arrived.

The `check-follow-up-results` skill separates those cases. It belongs to Lead Follow-Up for GoHighLevel, a MakeBox plugin in the Claude marketplace, and it shows three things about GoHighLevel follow-up messages: which were delivered, which failed, and who wrote back.

The skill is meant for plain questions of the kind the rep already has. Its description says to use it when someone asks "did they reply, was my SMS delivered, or how did the follow-ups go". With the plugin added to Claude, he can ask whether Monday's texts were delivered, and the failed messages are shown apart from the delivered ones that got no reply.